Staff at a restaurant group use two email domains: the main brand's and a regional one. The developer of the group's seat-cleanup script relies on seeing when people delete their Claude accounts, and those records no longer arrive for the regional addresses.

Since the November 13, 2026 change, the Compliance API Activity Feed has recorded activities that belong to a member's account only for email addresses on a domain verified by the parent organization. Sign-outs, account deletions, and sign-ins by email link or social login are among them. Recording these activities for members on other domains required verifying those domains, so the remedy is to verify the regional domain.

Verifying a domain can affect SSO (single sign-on), so the developer should review that effect with whoever runs the group's SSO setup before verifying. SSO sign-ins themselves were recorded as before.